**Q: My stdio MCP server reads files relative to its project folder and needs a couple of environment variables. How do I set that up when the Inspector launches it?**

Two MCP Inspector flags cover this, and the web, CLI and TUI clients all accept them. `--cwd <path>` sets the working directory of the stdio server process. `-e <KEY=VALUE>` sets an environment variable for the server, and it is repeatable, so pass it once per variable:

```bash
mcp-inspector node build/index.js --cwd /srv/myserver -e LOG_LEVEL=debug -e REGION=eu
```

The variable names here are placeholders for whatever your server reads. Both flags concern stdio servers.